An empty list is the expected outcome when your code scans a Claude API response for client `tool_use` blocks and Claude called nothing but server tools. There is nothing for you to answer, as the API normally includes each server tool's result in that same response. The exception is a suspended turn, which you continue by passing it back unchanged (or, for a pause under the Resumable Messages beta, with the resumption token). One stop reason that signals such a suspension is `pause_turn`.